**Q: Which Claude Code version do I need for Claude Sonnet 4.6?**

Support for Claude Sonnet 4.6 arrived in Claude Code 2.1.45, released February 17, 2026, so you need that version or a later one. Check what you have installed with:

```bash
claude --version
```

A related notice followed two days later. The notes for Claude Code 2.1.49 (February 19, 2026) said that Sonnet 4.5 with 1M context was being removed from the Max plan in favor of Sonnet 4.6, which by then had 1M context, and they asked users to switch models with the `/model` command.